Someone sizing a document collection for Claude Opus 5.6 can count on roughly 2.5M Unicode characters, or around 555k words, filling its 1M-token context window. An estimate of about 750k words per 1M tokens would be too generous here, because it describes Claude models that predate the current tokenizer. That tokenizer arrived with Claude Opus 4.7. The rule of thumb that 200k tokens is roughly 150k words follows the older, more generous ratio.